**Q: My front end generates a temp ID for each outgoing message. Will Claude Managed Agents events come back under that ID?**

The `event.id` you see on the session stream is assigned by the server, and connecting it to your locally rendered message is your application's job. The approach is application-specific, with two typical options.

One is to take the link from what `events.send()` returns; in the TypeScript SDK that call is `client.beta.sessions.events.send`. The other is FIFO ordering: pair the oldest unmatched local message with the next new message ID that appears on the stream.

A `user.message` appears twice, once with `processed_at` null and once with a timestamp. After the link is made, use `event.id` to move that message from pending to acknowledged.